# Review: an AWS KMS key policy from an EFS customer

A platform company using Enterprise Frontier Safeguards (EFS, in beta on Claude Platform) asked a customer to create an AWS KMS key. The customer shared this fragment of their key policy, noted that the UUID came from their own Anthropic organization, and said they planned to restrict the key to one workspace.

```json
"StringEquals": {
  "kms:EncryptionContext:anthropic:org_uuid": ["<ORGANIZATION_UUID>"]
}
```

**Comment 1: a condition is missing.** For a customer-held key, the block names the customer's user profile as well as the organization:

```json
"StringEquals": {
  "kms:EncryptionContext:anthropic:org_uuid": ["<ORGANIZATION_UUID>"],
  "kms:EncryptionContext:anthropic:user_profile_id": ["<USER_PROFILE_ID>"]
}
```

**Comment 2: the organization is wrong.** The value must identify our organization that carries customers' traffic. Neither the customer's organization nor our internal organization belongs here. We copy the UUID from the organization settings page in the Claude Console and drop the `org_` prefix.

**Comment 3: no workspace restriction.** The key should not be limited to specific workspaces.

**Comment 4, on our own process.** We should have filled in the setup template before sending it. That means replacing each `<ORGANIZATION_UUID>`, replacing each `<USER_PROFILE_ID>` with this customer's user profile ID, and adding where to send the details.

**Comment 5: what happens next.** The customer returns the key's ARN. We check the AWS account in it against our records, or through a contact we already trust, before registering anything. Anthropic does not verify who owns a key, and the owner controls how this customer's data is encrypted.